**I planned a boolean `is_ok` column for Security posture controls pulled from the Compliance API. Good enough?**

A boolean would lose information, because Security posture in claude.ai has four results, and every control in its list gets exactly one of them:

- `passed`: meets the recommended value, or a Completed or Accepted risk attestation is in effect
- `failed`: misses the recommended value, or is attested as Failed
- `not_attested`: a manual control with no attestation in effect
- `descriptive`: not rated

An attestation is a person's recorded statement about a control. Store the identifier itself in your column. The current-results endpoint returns it in the `rating` field of each control it lists, alongside `id` and `display_name`.